Blank timestamps in a ski resort's trail-report log looked like data loss to the Go developer who built it. Some instructions sent to the agent showed an empty time, which filled in later.

Nothing was lost. Each event in a Claude Managed Agents (beta) session's history has a `processed_at` timestamp, set when the event finishes processing. It is `ProcessedAt` in Go and C#, and `processedAt` in Java and PHP. On an event you sent, an empty value means the event is still queued behind earlier events. Go shows empty as `time.Time{}`. Elsewhere it is `null`, `None` in Python and Rust, `nil` in Ruby, and `Optional.empty()` in Java.

Three event types are exceptions: `user.define_outcome`, `user.custom_tool_result`, and `user.tool_result`. These are processed on receipt and echoed back with the timestamp already populated.